**Q: My TypeScript Agent SDK app got `{}` back from the onboarding role picker. Did the user cancel?**

No. When the user closes the picker, the `ShowOnboardingRolePicker` tool returns `dismissed: true`. An empty object means something different: the user approved the tool call without picking a role. The output type in the TypeScript Agent SDK has two optional fields:

```typescript
type ShowOnboardingRolePickerOutput = {
  role?: string;
  dismissed?: boolean;
};
```

That gives you three cases to handle. If `role` is present, the user either picked one of the role chips or typed a role of their own. If `dismissed` is `true`, the user closed the picker. If the object is empty, the call was approved and no role was chosen.